**When per-group chat project figures exceed the organization total**

Adding up per-group rows for Claude chat projects can give a larger number than the organization-wide figure. The cause is overlap: someone who held two RBAC groups during the same UTC day, together or one after the other, is attributed to both. The rows do not divide users exclusively. This happens when a Claude Enterprise organization calls the Claude API's beta Get Chat Project Usage endpoint, `GET /v1/organizations/analytics/apps/chat/projects`, using a `read:analytics` key and this parameter:

```
group_by[]=rbac_group_id
```